The tools team at Andre's company published rules describing when each internal plugin should be recommended. A week later, developers using Claude Code in the terminal say they have never seen a recommendation, and the ticket lands with Andre, the IT administrator.

The `relevance` blocks in `marketplace.json` are only half the setup. In the terminal, Claude Code shows nothing from a marketplace until an administrator allowlists it, even if its entries declare `relevance`. Andre does this in managed settings by adding the marketplace's name to `pluginSuggestionMarketplaces`. Because this is not the official Anthropic marketplace, he declares its source too:

```json
{
  "extraKnownMarketplaces": {
    "your-marketplace": {
      "source": { "source": "github", "repo": "your-org/your-marketplace" }
    }
  },
  "pluginSuggestionMarketplaces": ["your-marketplace"]
}
```

Matching plugins are then suggested, and Claude Code leaves the installation to the user.